Kwame built a logistics agent with two tools: one reads route files from disk, the other queries a slow, rate-limited shipping API. Since he began dropping old tool output from the conversation, the shipping API has been called more often than before.

That pattern can come with tool-result clearing in the Claude API (`clear_tool_uses_20250919`, beta `context-management-2025-06-27`). Some results get replaced with placeholders before the agent is done with them, so it fetches them again, and a run with clearing may make more tool calls than one without.

What that costs depends on the tool. Re-reading a local file is nearly free, while re-calling a rate-limited or slow API is not. Kwame can adjust `keep` and `trigger` to change how often re-fetching happens, or use the list-based `exclude_tools` setting, which exempts specific tools from clearing.